Dreams, a research-preview feature of Claude Managed Agents on the Claude API, are asynchronous jobs that rebuild an agent's memory store from past session transcripts. A dream typically takes minutes to a few hours, with the number of input transcripts driving the duration. The caller follows progress by polling the dream by its ID, as in this Python SDK loop, where `dream` is the object returned at creation:

```python
while dream.status in ("pending", "running"):
    time.sleep(10)
    dream = client.beta.dreams.retrieve(dream.id)
    print(f"status={dream.status} input_tokens={dream.usage.input_tokens}")
```

Each pass prints the current status and the input token usage.